After enabling sandboxing in Claude Code, a security-minded team lead noticed a shell command running outside the sandbox without anyone being asked. She had assumed that a confined command stayed confined.

The default behavior explains it. Sandboxing has the operating system limit which paths Bash commands can write to, but by default a sandboxed command can be retried outside the sandbox. An allow rule, or `bypassPermissions` mode, can approve that retry with no prompt. A session with a matching allow rule can therefore run the command unsandboxed without her seeing a question.

Strict sandbox mode is the feature she needs, because it turns the retry off. It applies whether or not Claude Code's critical-path check, which watches `rm` and `rmdir` for protected directories, recognizes the command. Even with the retry off, sandboxed commands can still delete the working directory.